**`replacesBuiltinTools` for Web Search**

In Claude Desktop on third-party (3P), version 20.24353.0 or later, `replacesBuiltinTools` on a remote MCP server's `managedMcpServers` entry makes Web Search call that server's search tool rather than the provider's search. Substitute your tool's own name for `search_web`:

```json
"replacesBuiltinTools": { "WebSearch": "search_web" }
```

The search terms reach the tool in an argument named `query`. Web Search is off when `disabledBuiltinTools` lists `"WebSearch"`, or when the built-in web search is configured too. Earlier versions search through your provider.